A product manager picks a search component because its code is public on GitHub and the project calls itself open. He later hears that its terms might restrict a competing service. The `/oss-review` skill in Anthropic's claude-for-legal ip-legal plugin names the licenses behind this confusion: SSPL, BUSL, Commons Clause, Elastic License and Confluent Community. It calls them non-OSI licenses posing as open source. They are source-available, and they restrict commercial use, competing-service use, or both.

The skill's instruction is to read the license rather than rely on GitHub's "open source" badge. It adds a warning about license changes: when a prior version was permissive and the current version is source-available, the pinned version matters. For his component, the review has to confirm which license covers the exact version the team pinned, and it flags the package at the top of the memo.